The Scope section of a Model Context Protocol (MCP) group charter marks out what the group covers. SEP-2149, the MCP Group Governance and Charter Template (a Process proposal created 2025-01-15, with Final status and kept as a historical record), gives it three parts. In Scope enumerates the group's responsibilities. Out of Scope states explicitly what is not within the group's purview, which prevents mission creep. Related Groups lists other Working Groups (WGs) or Interest Groups (IGs) whose work intersects, together with the nature of the overlap.